# Prompt Review: The Offer-Package Request for Claude Cowork

This prompt asks Claude Cowork to prepare materials for a job offer, working from a folder that contains the candidate summary, offer template, comp approval, and benefits one-pager:

```
Put together the offer package for our finalist. Fill out the offer fields for my review, draft a warm email to the candidate that sets up the call, and build a short HTML presentation I can screenshare on the offer call covering the role, the numbers, and why we're excited about them.
```

**Three deliverables in one request.** The email, the filled offer, and the deck are all named together. Since they are written together, they agree on title, numbers, and start date.

**"for my review."** These words turn the filled offer into a draft awaiting your approval. Nothing reaches the candidate or goes out for signature before a person has checked the numbers.

**"why we're excited about them."** This phrase requests personalized content. It draws specifics from the candidate summary into the screenshare deck, so the call begins with what this person brings instead of a generic pitch.

**Two suggested improvements.** First, append an instruction about uncertainty:

```
flag anything you're not confident about
```

With that line in the prompt, you know which parts of the draft to inspect first. Second, place an example you like in the working folder, such as an earlier offer email that read well. Claude matches its structure and voice. That second change needs a file in the folder rather than new wording in the prompt.